**We strip reasoning out of stored conversations. Could that hurt a fallback credit retry?**

*Our history layer drops thinking blocks to keep records small. Retries on the Claude API now fail with a "does not match" error, though my logged request objects look equal.*

It could. With fallback credit (beta, header `fallback-credit-2026-07-01`), the retry that carries the token from a refusal has to match the refused request. Code that removes thinking blocks before the retry goes out can make the API report a mismatch, even when the two bodies appear the same to you. Check whether your history layer runs between the refusal and the retry, and keep the thinking blocks in place. While you are there, confirm that both requests send the same betas, since that difference can produce the same message.